**Biomedical literature and Gene and protein lookup plugins**

Biomedical literature is a Claude Science plugin that covers two resources, PubMed and bioRxiv. Gene and protein lookup is another Claude Science plugin with a longer list: Alliance of Genome Resources, Antibody Registry, Ensembl, Ensembl BioMart, Europe PMC, Human Protein Atlas, InterPro, MyGene.info, Ontology Lookup Service, QuickGO, and UniProt. Both plugins are part of the **Claude Science: Life sciences** set in Claude.